Developers who use Claude Code to write software that calls the Claude API, or that is built on the Anthropic SDK, gained a dedicated skill for that work on March 5, 2026. It came with the Claude Code 2.1.69 release and was aimed at application building against those two tools. That skill was named `/claude-api`.